Digging through logs by hand is how a brewery's developer expected to verify a flag on her keg-ordering agent. The agent runs on Claude Managed Agents, and risk detection has raised a finding on one of its sessions. She wants to see the actual exchange before she changes anything.

The finding already carries its proof. When she expands it, the part labeled **From the transcript** shows the evidence. If an excerpt leaves her wondering what came before or after, she opens that excerpt and clicks **Open session** to read the whole session.

With that context she can decide between applying the fix recommended under **What to do** and dismissing the flag as a mistake. A dismissal can't be undone.